`Tool.builder()` in the Claude Java SDK has a `.cacheControl(...)` method, which puts prompt cache control on a tool definition. The method takes a `CacheControlEphemeral`, the same type that a system `TextBlockParam` uses. A top-level `.cacheControl(CacheControlEphemeral)` also exists on `MessageCreateParams.Builder`, the builder for the request itself. On either builder the call is written the same way:

```java
.cacheControl(CacheControlEphemeral.builder().build())
```

System text blocks are thus one location for cache control among three, next to tool definitions and the request level.